Hannah, who looks after tools for a newsroom, notices that signing in to an archive MCP server from Claude Desktop on 3P asks for every permission the server offers. She wants to request just two.

In the server's `managedMcpServers` entry, `oauth.scope` holds the OAuth scopes to request as one space-separated string. When it is unset, the app uses the scopes the server advertises, which explains what Hannah saw.

```json
"oauth": {
  "mode": "byo",
  "clientId": "<client-id>",
  "scope": "archive.read archive.search"
}
```

The scope names above are placeholders for the server's own. For Hannah the key is optional, but three settings make it required: `tenantId` (single-tenant Entra apps), `autoConnect` (sign-in without a Connect press) and `omitResource` (sending no OAuth `resource` parameter). Anyone who adds one of those must write `scope` as well.